**What coefficients does the Zoom plugin's Windows raw video sample use when it converts RGB pixels to YUV?**

It uses BT.601 formulas in integer arithmetic. The `RGBToYUV420` function in the Send Raw Video example (partner-built Zoom plugin, anthropics/knowledge-work-plugins) turns red, green and blue values into Y (brightness) and U and V (color) for the Zoom Video SDK:

```cpp
int Y = ((66 * R + 129 * G + 25 * B + 128) >> 8) + 16;
int U = ((-38 * R - 74 * G + 112 * B + 128) >> 8) + 128;
int V = ((112 * R - 94 * G - 18 * B + 128) >> 8) + 128;
```

Each formula adds 128 to the weighted sum and shifts right by 8 bits. Y then receives an offset of 16, while U and V each receive 128.